A billing supervisor has a stack of discharges dated November 2025 and a reference spreadsheet built the year before. She suspects that some of its rows are out of date. Claude's ICD-10 connector serves the FY 2026 ICD-10 release, which became effective October 1, 2025 and applies to patient encounters and discharges through September 30, 2026. Her November discharges fall inside that window. The release includes over 550 diagnosis code changes: 487 additions, 28 deletions and 38 revisions, so an older spreadsheet may lack new codes or still carry deleted ones. She can connect ICD-10 Codes to Claude and ask it to validate the codes in her spreadsheet against the 2026 code sets. Encounters dated outside October 1, 2025 to September 30, 2026 are not in the FY 2026 period.